**Q: Every time I run `claude plugin list` it tells me `installed_plugins.json` "could not be read and was rebuilt". Why, and why does it keep repeating?**

The note `installed_plugins.json could not be read and was rebuilt` concerns a copy of Claude Code's plugin install list that wasn't valid JSON or wasn't a list of plugins. A file in that state can't say what you installed.

The note gives the path of a kept file named `installed_plugins.unreadable.<date>.<hash>.kept`. It repeats because `claude plugin list` prints it for as long as that `.kept` file sits beside `installed_plugins.json`, so seeing it again doesn't by itself signal a new failure. Open the kept file to see what the old list recorded, and reinstall any plugins you're missing.